A configuration file for a multi-cloud deployment of Claude Haiku 5.5 needs special entries for just two platforms. Microsoft Foundry, Claude Platform on AWS, the Claude API, and Claude Models on Google Cloud, whether Google managed or Anthropic managed, can share one value, `claude-haiku-5-5`. The entry for Amazon Bedrock is `anthropic.claude-haiku-5-5`, while Amazon Bedrock (bedrock-runtime) takes the longer form `global.anthropic.claude-haiku-5-5`.